`rate_limit_type` is the field of the Python Agent SDK's `RateLimitInfo` dataclass that says which rate limit window applies. `RateLimitInfo` is the state attached to a `RateLimitEvent` message. The field's type is `RateLimitType | None` and it defaults to `None`; when set, it holds one of five strings.

```python
RateLimitType = Literal[
    "five_hour", "seven_day", "seven_day_opus", "seven_day_sonnet", "overage"
]
```